**Claude support for unresolved Claude Science problems**

Claude support is the place to turn when the troubleshooting fixes for Claude Science (beta) don't solve your problem. The Help Center page for contacting support is support.claude.com/en/articles/9015913. Your message should include two things: what you asked Claude, and what Claude showed you. For a failed install, for example, that means your request and the error message that appeared.